**Is it worth guarding against `generating:` being unsupported when I only use built-in constants such as `.opus5_5` and `.sonnet5`?**

Those constants are covered. In Claude for Foundation Models (Swift, beta, for Apple's OS 27 betas), every compiled-in `ClaudeModel` constant lists structured output among its capabilities, the declaration of what a model accepts. Requesting a `@Generable` type with `generating:` is therefore supported on all of them.

The case to plan for is a `ClaudeModel` that you declare yourself for an ID that isn't compiled in. If its capabilities lack structured output and you pass `generating:`, the package throws `LanguageModelError.unsupportedGenerationGuide`. It never degrades silently, so the mismatch shows up as a thrown error, which a `catch let error as LanguageModelError` clause receives.